`jwks_uri` and any introspection endpoint belong to the MCP server's side of split metadata, the Claude Enterprise method that puts tunnel hostnames in OAuth documents for an MCP tunnel. Keep both on a hostname that the MCP server can reach when you edit the authorization server's document. One more value carries over: `code_challenge_methods_supported` keeps `S256`.

```json
"code_challenge_methods_supported": ["S256"]
```